Beatriz administers Claude for a software company where people chat with Claude, delegate tasks in Cowork, and write code in the terminal with Claude Code. She already streams Cowork events to her dashboards, but she wants a single record across all three products that shows who ran each session.

The Compliance API provides it. Alongside Claude chats, it covers Cowork used through Claude, Claude Desktop, and Claude Mobile, and Claude Code used through the CLI and Claude Desktop. The result is one audit trail in which every session is attributable to an individual user. Beatriz doesn't have to give up her dashboards: organizations using OpenTelemetry monitoring for Cowork, available on Team and Enterprise plans, can run it in parallel with the Compliance API. The OpenTelemetry stream also covers Cowork on web and mobile.